Setting up the intent home, the shared version-controlled store for `intent.md` proto-specs, is a one-time task for the platform or engineering team in Anthropic's AI-native SDLC playbook. A technical team member stands it up and decides who is allowed to write to it. After the repository exists, contributors with no git experience don't have to use git themselves. A connector to the version-control system, such as GitHub, lets Claude commit markdown files for them from claude.ai or Cowork.